An astronomy club's observing-night planner makes short Claude API calls, and its cache already reads well. The volunteer who audits it finds nothing worth changing and worries that an empty result looks like a failed review, so he considers inventing a tweak.

He doesn't need one. In a Claude API cost-optimization pass, a lever must clear the ranking floor, the cutoff for being worth a change. When none does, the changes deliverable is "no changes recommended". That counts as a successful outcome and is stated plainly, without a manufactured lever.

The phrase also fits the report's closing section, "Next step / approvals needed", which can hold one of three things: a measurement budget ask, an eval prerequisite, or "no changes recommended". The cost profile and plan is still delivered, including the skipped levers and their reasons.